On an animal shelter's adoption site, every paw icon wiggles and every card bounces on hover, yet the page itself just pops into view. The developer built it in React with Claude Opus 4.6 and asked only for "some animation."

Better direction is available in Anthropic's sample `<frontend_aesthetics>` snippet for the system prompt. Its motion guidance reads:

```text
- Motion: Use animations for effects and micro-interactions. Prioritize CSS-only
solutions for HTML. Use Motion library for React when available. Focus on high-impact
moments: one well-orchestrated page load with staggered reveals (animation-delay)
creates more delight than scattered micro-interactions.
```

The tooling depends on the stack: CSS-only solutions come first for HTML, while React work uses the Motion library when it is available. Micro-interactions are still allowed, but the emphasis goes to high-impact moments. For the shelter, that suggests one coordinated page load in which the pet cards appear in a staggered sequence.